**No need for a panic export of everything**

The night before recording is paused at a furniture-assembly marketplace, a developer starts copying every list she can reach into spreadsheets, afraid it will all be gone afterward.

Two kinds of data only become unreadable for a while when the Compliance API is turned off. The first is Access Transparency events, for organizations enrolled in Access Transparency: they keep being recorded, and the Activity Feed returns them once the Compliance API is on again. The second is plugins, connectors, and connector requests read through the Admin API with the `read:compliance_org_data` scope: keys can't read them during the off period and can again afterward.

A copy of the plugin and connector lists helps only if someone needs them during the pause. The real losses are elsewhere: new Activity Feed activity and, for Claude Enterprise organizations, local session transcript content are never captured while the API is off.